**Q: Our error handling was written against Anthropic C# SDK 12.9.0 and just inspects exception text. Did later versions add anything more structured for failures or stops?**

Yes, the next two releases did. Version 12.10.0 of the Anthropic C# SDK (2026-03-31) added an `ErrorType` property to API error exceptions. A day later, version 12.11.0 (2026-04-01) added structured `stop_details` to message responses.

The two live in different places: `ErrorType` is on the exceptions for API errors, while `stop_details` is part of a message response. Version 12.11.0 also enabled gzip decompression in the client. Your current version, 12.9.0 from 2026-03-16, predates all three changes, so upgrading to 12.11.0 or later brings them in together.